To check the work of an unattended Claude Code run, look over its changes, or turn them into a pull request, open the session that the run produced. A Claude Code cloud scheduled task (research preview, previously a routine) starts a separate full session every time it runs. You reach any of these sessions from the task's detail page by clicking the run in the **History** list.